Reviewing and redlining contracts, researching the law, performing diligence on mergers and acquisitions, preparing privacy impact assessments, managing matters, monitoring regulation and overseeing outside counsel are all tasks that legal teams bring to AI, by Anthropic's account. In the foreword of its guide "Claude for the legal industry," Anthropic reports that legal teams are doing each of these with Claude.